**Can I merge or trim content blocks after a fallback?**

*Our history layer normally joins adjacent text blocks and drops anything the UI doesn't render. Safe to run that on a Resumable Messages turn that fell back to another model?*

No. After a fallback with Resumable Messages (a Claude API beta, header `resumption-2026-10-08`), later requests must carry every complete content block exactly as you received it. Joining, editing or dropping complete blocks breaks that rule. It covers refused text that the new model started again after the `fallback` block, which marks the takeover: you hide that earlier copy from users but still send it. Tool calls without results before the `fallback` block in the same `assistant` message also go back unchanged, and the API skips them.